**Is this Claude model offered in my Google Cloud region?**

The set of Claude models is not the same in every region of Claude Models on Google Cloud (Google managed). A model that one region offers may be missing from another, so a developer who plans to use a region such as `us-east5` should confirm what it serves. Google Cloud's page titled "Anthropic Claude models on Agent Platform" answers that question, and so does a search for "Claude" in Model Garden.